The volunteer secretary of a community choir has to produce an email about the spring concert. He can say what it should contain, but he has never written the code that lays out an email, and he wants to see the result before anyone else does.

With the Constant Contact app for Claude, he describes the email he wants: the concert, the date, the venue and the tone. The app then generates the HTML, the markup that defines the email's content and layout, and renders a live preview of it. His part at this stage is the description, since the Constant Contact app writes the HTML itself. The preview shows him the rendered email, so he can judge the draft by looking at it.